Will a feature from the first-party Claude API also work through an AWS account? On Claude Platform on AWS the answer is yes, unless the feature appears among the documented feature limitations. Requests go directly to Claude API endpoints, and because Anthropic runs both platforms, most new capabilities and betas arrive without being integrated separately. For a beta feature, send the standard `anthropic-beta` header.